**Q: Sandboxed builds need `/tmp/build`, kubectl needs to update my kubeconfig, and I don't want `~/.pgpass` readable. Config?**

All three fit in the `sandbox.filesystem` object of a Claude Code `settings.json`, which sets the paths sandboxed commands can read and write:

```json
{
  "sandbox": {
    "filesystem": {
      "allowWrite": ["/tmp/build", "~/.kube"],
      "denyRead": ["~/.pgpass"]
    }
  }
}
```

The `allowWrite` array grants write access to the build directory and to `~/.kube`, which covers your kubeconfig. The `denyRead` array hides the PostgreSQL password file. In these lists `/tmp/build` is an absolute path, and the `~/` prefix resolves against your home directory, so `~/.kube` becomes `$HOME/.kube`.